**Q: I went looking for a "list my sessions" tool in the Managed Agents TypeScript MCP server quickstart and found nothing. I'm guessing it's missing because it would reveal every session in the workspace?**

That guess is correct. The server in anthropics/claude-quickstarts (`managed-agents/mcp-server-typescript`) does not expose the Claude Managed Agents `sessions.list` endpoint, because calling it would enumerate every session in the workspace that the server's credentials belong to.

You can add it yourself, but the quickstart advises doing so only with the allowlist filter that `listAgents` uses. The allowlist is the `ALLOWED_AGENT_IDS` setting, which narrows what the server can reach to the agents you name.